**Q: My understanding is that having a second model play the customer is better for discovering test cases than for scoring an agent. Correct?**

That matches Anthropic's guide to the anatomy of effective commerce agents. It calls simulated-user evals, where a second model plays the user and a judge grades the whole conversation, a poor tool for measurement. Two non-deterministic systems interacting need larger samples, cost more per trial, are harder to judge, and produce failures that are hard to attribute. The guide does find them useful for finding coverage gaps and for a general vibe check. Its advice is to use them to discover cases, then write each one as a snapshot: a constructed conversation state plus a test user message.